**Q: My code really does need to call the Claude API with my Console key from inside a Claude Code cloud session. Where's the setting for that?**

It's on your plan's **Capabilities** page, where you allow either your Claude Console organization or every organization:

- **Pro, Max, and Ultra**: go to **Settings > Capabilities**.
- **Team and Enterprise**: ask an Owner to make the change at **Organization settings > Capabilities**.

The step is needed because, starting the week of December 14, 2026, Anthropic-hosted sessions with **None** or **Limited** network access block some calls made with another organization's credential, and Console keys count as such. Allowing every organization isn't recommended. If the page doesn't let you allow organizations, or the calls still fail, run the program outside the session.